An open source maintainer gets an issue titled "pane is blank." His Claude Code mod shows a chart that looks fine in the Desktop app, but the reporter runs Claude Code in a terminal. The pane returns nothing but an `Svg` element, which draws SVG documents in the Desktop app and the VS Code extension; in the terminal such a pane opens empty. The fix belongs in the mod's `ui.render` handler, the function registered with `on('ui.render', { component: 'Pane' }, async ($, e, next) => ...)`. There he checks `e.surface` and returns a different element tree when the pane is drawn in the terminal. That alternative tree could be a `Raster`, the grid of colored character cells that the terminal draws, or a plain summary such as `Text({ children: ['Plain text'] })` carrying his own wording.